Saving time is the benefit claimed on the Claude marketplace for pairing Claude with the Affinity by Canva desktop app. By the listing's account, the time comes from having repetitive tasks automated, or from building entirely new tools and workflows for Affinity that are kept and used again whenever they are needed. The software credited with doing this is the Affinity MCP server.